A medical writer is preparing a new pain study protocol, and a colleague suggests a shortcut for patients who drop out: treat them as if nothing changed after they left. She wants to know whether to write that in.

That approach corresponds to LOCF, and the clinical-trial-protocol skill in Anthropic's anthropics/life-sciences repository is cautious about it. In its missing-data guidance for protocol Section 9.4.10, LOCF is "Generally NOT recommended unless field standard". The skill also notes the assumption that LOCF carries, which is no change after dropout.

Her first check is whether LOCF is the standard in her field. If it is not, the skill's other primary approaches are MMRM (Mixed Model for Repeated Measures) and multiple imputation. Whichever she selects, the skill asks for a rationale based on expected missingness patterns and the literature.